Confirmatory proof for a registration trial cannot come from exploratory analyses, yet any such analyses that are planned should still be written into the protocol. Both points are made in FDA-Clinical-Protocol-Template.md, the suggested format for NIH-funded Phase 2 and 3 trials that accompanies the anthropics/healthcare clinical-trial-protocol skill. They appear under Statistical Analyses in Section 9.4.9, titled Exploratory Analyses.